The `schemars` feature of the `anthropic` crate, Anthropic's public beta Rust SDK, enables JSON schemas derived from Rust types. For structured outputs it serves `Messages::parse` and `JsonOutputFormat::for_type`. For tools it serves `Tool::for_type` and `Tool::strict_for_type`. `BetaTool` and the other beta types carry the same methods. The feature is not part of the default set, so a project adds it by name:

```sh
cargo add anthropic --features schemars
```